Marcus, a test engineer at a game studio, needs his Claude Code plugin to remember more than on or off. He has a size limit, a folder path and several file types to store, and he wonders whether one small file can hold such different values.

It can, as the advanced configuration template in the plugin-dev toolkit's plugin-settings skill shows. The frontmatter (the YAML between the `---` lines) of `.claude/my-plugin.local.md` mixes booleans, numbers, quoted strings and inline lists:

```markdown
---
enabled: true
strict_mode: false
max_file_size: 1000000
allowed_extensions: [".js", ".ts", ".tsx"]
enable_logging: true
notification_level: info
retry_attempts: 3
timeout_seconds: 60
custom_path: "/path/to/data"
---
```

The sample keys `strict_mode` and `enable_logging` are booleans, while `max_file_size`, `retry_attempts` and `timeout_seconds` are numbers. `custom_path` is a quoted string, and `allowed_extensions` is an inline list. Marcus models his limit, path and file types on the matching lines.